**How long does a work item sit unacknowledged in a self-hosted environment before a poll reclaims it, and can I change that?**

Five seconds by default. The Claude API's beta Poll for Work endpoint (`GET /v1/environments/{environment_id}/work/poll`) takes an optional numeric query parameter, `reclaim_older_than_ms`, which reclaims work items that have not been acknowledged and are older than the number of milliseconds you give. Omit it and 5000 ms applies. The smallest accepted value is 1.

For example, `reclaim_older_than_ms=10000` targets unacknowledged items older than ten seconds. Keep in mind that the pre-built environment worker in Anthropic's SDKs and CLI calls this endpoint on its own, so you don't have to invoke it directly.